Work that Claude has in progress in a Slack channel can be cut short by an automated configuration run. When a repository is synced to Claude Tag through the Claude Tag API (beta, limited to Claude Enterprise organizations), one particular difference can end running sessions, so review the planned updates for it first. The setting involved governs Claude's behavior when a Slack guest is in the channel, with `restrict` as one of its values, and it is named the guest policy.